An administrator finishing an investigation on a self-hosted Claude Managed Agents server wants the agent's idle sessions to keep `/workspace` after the unpause. Their idle time has to be reset, once the agent has reached `paused` and just before the unpause request. This Python loop filters by agent and by the `idle` status, then updates each session without changing anything:

```python
client = Anthropic()

for session in client.beta.sessions.list(
    agent_id="agent_local_011CYm1BLqPXpQRk5khsSXrs", statuses=["idle"]
):
    print(session.id, client.beta.sessions.update(session.id).updated_at)
```

The call that performs the reset is `client.beta.sessions.update(session.id)`, which receives only the session ID.